Creating a website with AI and publishing it on a domain of the user's choosing is the purpose of a Claude-powered feature that took one presentation company beyond slides. The feature was a recent release when Anthropic published its customer story on the company, and so was the company's Series A round, which Accel Partners led. Both belong to Gamma, the AI-powered presentation platform founded in 2020.